A payments team has a small local program that vets Claude's actions before they run. After the administrator shut off locally run tool servers, one developer found every vetted action refused, while another saw the same actions run unprompted.

Both symptoms come from a Claude Code hook that checks tool calls through a local MCP server. With **Allow local MCP servers** off in the Enterprise Admin Console, that server is stopped and the check doesn't run. If the hook sets `onFailure` to `block`, Claude Code refuses every call that the hook matches. Otherwise, calls run without a prompt when the permission rules or permission mode allow them. Interactive terminal sessions start in Auto mode by default, unless **Allow Auto mode** is off.

To restore the check, the administrator adds the server's command to `allowedMcpServers` in the JSON on the **Claude Code** page.